**Refreshing an MCP webhook without knowing whether it survived**

A webhook client does not have to check whether its subscription is still live before refreshing under the Model Context Protocol Events extension (SEP-3415, Final, created 2026-10-05). The same request works either way. An active subscription ignores the supplied position, while a lapsed one, or a restarted server, uses it as the place to replay from. The client therefore stores the newest position it has seen, from a delivered payload or from a subscribe or refresh response, and sends it as `cursor` in each `events/subscribe` call.